**Q: I read the steps for user profiles on Claude in Microsoft Foundry: create them on the Claude API, get the organizations linked, send the header. Our deployment is hosted on Azure. Can I just follow along?**

Not yet. Those steps, including sending the ID in the `anthropic-user-profile-id` header, are for Claude in Microsoft Foundry deployments hosted on Anthropic. A Foundry deployment can instead be hosted on Azure, as yours is, and in that case you contact your Anthropic account team before you send any user profile IDs, the identifiers that attribute requests to your end customers. Teams unsure of their setup should first check whether each deployment is hosted on Anthropic or on Azure.